A pizza chain's ordering bot runs on Claude Sonnet 5.5. When a customer asks for extra olives, the reply lags, and the usage data shows reasoning tokens on trivial turns. The developer added "keep it quick" to the system prompt and saw little change.

Claude Sonnet 5.5 uses adaptive thinking, in which Claude determines for each request whether to think and for how long. On three models, Claude Sonnet 5.5, Claude Fable 5.2, and Claude Haiku 5.5, a prompt doesn't reliably reduce that thinking. The control to reach for is effort, a calibrated level that shapes how much Claude thinks. Lower the effort level, rerun the same orders, and compare `thinking_tokens`:

```json
{
  "usage": {
    "output_tokens": 505,
    "output_tokens_details": {
      "thinking_tokens": 163
    }
  }
}
```

Check answer quality too, since less thinking can hurt requests that need it.